**Q: I've run plenty of small jobs in Claude Code, but now I have a big one that could go in several directions. Does Baton have a method for kicking that off?**

Yes. The Baton plugin's `baton-plan` skill exists for starting a large or multi-direction task. It tells Claude to set the goal first. After that come parallel research rounds that approach the question from several angles, with a limit of up to two rounds. While building the plan, Claude is told to keep facts that have sources apart from questions that remain open. `baton-plan` is one of five skills in Baton, a plugin that carries tasks, decisions and next steps between Claude Code sessions.